Spellbook, which builds Claude-powered contract review for lawyers, tracks how many of its AI suggestions users accept. "For every suggestion we provide, we measure how many actually get accepted by a user," CEO Scott Stevenson said in Anthropic's case study. He said the company considers this better than an eval, meaning a test that scores model output, because acceptance captures users' subjective preferences and shows whether Spellbook is meeting them.